**Reaching Claude through a cloud platform from Rust**

Calling Claude through a supported cloud platform from Rust takes two steps: enable that platform's Cargo feature on the `anthropic` crate, and use the client made for that platform. Setup instructions ship in the crate itself, in the file `src/platforms/<module>/mod.rs`, where `<module>` is the platform's module name. All of these clients in the Claude API Rust SDK live under `anthropic::platforms`, such as `anthropic::platforms::bedrock_mantle` for Amazon Bedrock.